**Why non-Node hosts need the env shim**

A non-Node runtime hosting the Chat SDK × Claude Managed Agents quickstart needs the platform's Node-compat env shim turned on. The purpose is to have secrets such as `ANTHROPIC_API_KEY` sitting in `process.env` ahead of any import, a condition that applies to every host. The ordering matters because the Anthropic client picks up `process.env` at module scope, when the file is loaded, in `src/managed-agents.ts`.